**`char_location`, `page_location` and `content_block_location`**

These three names are the citation types of the Claude API, and one response can contain all of them. The type depends on the document being cited. `char_location` refers to plain text and uses `start_char_index` and `end_char_index`. `page_location` refers to a PDF and uses `start_page_number` and `end_page_number`. `content_block_location` refers to a custom content document, supplied as a list of blocks, and uses `start_block_index` and `end_block_index`.